**Case study: a Claude API business expands to two more clouds**

A language-practice company serves its end customers on the Claude API, and each customer has a user profile whose ID attributes requests to them. The company now adds Claude Models on Google Cloud (Google managed) and a Claude in Microsoft Foundry deployment hosted on Anthropic.

The profiles stay in the Claude API organization that already serves the customers, so each customer keeps one profile and one ID. For Foundry, the Claude API is also the required home, since Microsoft Foundry doesn't offer the `/v1/user_profiles` endpoints.

Both new platforms need a link first, but the thing being linked and the procedure differ.

*On Google Cloud (Google managed)*, the unit is the project. The company links every Google Cloud project that will send user profile IDs to its Claude API organization, then reports the list of linked projects to its Anthropic account team. This company doesn't offer zero data retention (ZDR). One that does should review keeping ZDR off a Google Cloud project before it links a project for end customers who aren't eligible.

*On Foundry*, the unit is the organization that holds the Foundry resource. The company gives its account team the resource's Azure tenant ID along with the ID of the organization that creates the profiles, and it waits for the team's confirmation of the link.

Had the company chosen Claude Platform on AWS or Claude Models on Google Cloud (Anthropic managed) and created profiles in its organization on that platform, there would have been nothing to link.